Noor is a platform engineer whose company already has Zoom credentials that one backend system uses to talk to another. She wonders whether she can reuse them to give Claude access to meeting content, or whether she needs a token tied to a person.

The zoom-mcp runbook in the partner-built Zoom plugin, from Anthropic's knowledge-work-plugins repository, answers under the heading "Auth Reality Check". It names user OAuth as the documented execution path for Zoom MCP content tools in this plugin, and it warns: "Do not rely on Server-to-Server OAuth as a supported MCP auth model here."

Noor therefore obtains a user OAuth access token, following the skill's `concepts/oauth-setup.md` guide, and exports it as the plugin's README shows:

```bash
export ZOOM_MCP_ACCESS_TOKEN="your_zoom_user_oauth_access_token"
```